Can one call on a Go stream hand back Claude's finished message? In the Claude API Go SDK, the stream from `client.Messages.NewStreaming` is read event by event, and the full message is built from those events by feeding each one into `Accumulate` on an `anthropic.Message` value. Searching the stream for a shortcut named `GetFinalMessage()` turns up nothing, since the stream has no method by that name.

```go
stream := client.Messages.NewStreaming(ctx, params)
defer stream.Close()

message := anthropic.Message{}
for stream.Next() {
    event := stream.Current()
    if err := message.Accumulate(event); err != nil {
        log.Fatal(err)
    }
}
if err := stream.Err(); err != nil {
    log.Fatal(err)
}
```